A security engineer at a retailer had set Claude's built-in browser to block every site except a short list. After an update he saw an allowed page pull scripts from a host that was not on that list.

This was a reported change. For third-party (3P) deployments where `builtinBrowserDefaultDomainPolicy` is `block`, Claude Desktop v20.3155.1 (2026-12-24) let an allowed page load scripts and images from other sites and send them data. To limit that, an administrator lists the hosts that he allows, together with the allowed sites, in `allowedEgressHosts`. The engineer therefore entered both his permitted sites and the extra hosts that they need. The list has a side effect: Claude's commands can reach those hosts too, so each entry opens more than the browser.